Going from 7.9 minutes per problem to 4.5 minutes took no change of model in one of Anthropic's search measurements. Both timings belong to Claude Fable 5 on DeepWideSearch, whose questions span 15 domains and require gathering many rows through multi-hop retrieval (3 runs per configuration). The slower figure is the model's default. The faster one came from lowering the Claude Platform's effort level, the per-request setting that exchanges cost for intelligence, to `low`.